**Q: I'm moving from Claude Max to Ultra partway through my billing period. Do I have to wait for renewal before I see more API credits? I pay via Google Play, if that matters.**

It matters for timing. In the standard case, upgrading from Max to Ultra gives you prorated Claude API credits right away, followed by $200 USD every billing cycle in your linked Claude Console organization. That replaces the $100 USD monthly credit on Max. For subscriptions through Google Play, like yours, the $200 USD credit shows up later, and no later than your next renewal.